**What happens if Claude Code's executable changes under a running session**

A Claude Code session still needs its executable file after it has started. If that file is truncated, or is deleted on network storage, for instance by an upgrade, the session can no longer read it and may exit. Opening a new session gets work going again. Where Claude Code lives on network storage, its network-storage install procedure keeps upgrades from removing a binary that is still in use. The shell reports this kind of exit as `Bus error`, although an unreadable executable is only one cause of that message.